`adjust_store_inventory` and `commit_store_inventory` are the two store inventory tools in the GoDaddy plugin for Claude. The same tool list holds four archiving tools: `archive_store_collection`, `archive_store_product`, `archive_store_variant` and `archive_store_variants`. Among the archiving tools, only the variant one is listed in both a singular and a plural form. The plugin's listing offers storefront management to existing GoDaddy customers.